An engineer at an education startup, Dele, keeps an inventory of every external call that his service makes, with a column for the returned type and another for whether the call is beta. A teammate has added a request that looks up which Anthropic organization their API key belongs to, and Dele needs to fill in the row.

The request goes to the Claude API's Get Current Organization endpoint, `GET /v1/organizations/me`, which retrieves information about the organization associated with the authenticated API key. It is documented in the beta section of the Claude API reference, and what it returns is a `BetaOrganization` object.

Dele records the method as `GET`, the path as `/v1/organizations/me`, the return type as `BetaOrganization`, and marks the row as beta. For a sample value he notes the example 200 response, which shows `id`, `name` and `type`.